**We just turned on prompt caching for our agent. What share of input coming from the cache counts as good?**

Production data gives a reference. Anthropic aggregated first-party Claude API usage for the 14 days ending August 23, 2026. The unit was an organization-day, one organization's traffic for a day. It counted as an agent loop if requests carried tool definitions and results, prompts averaged 9 or more prior tool calls, caching was used, and at least 10 such requests were made. The median cache-read share was 84.2% of all input tokens, and the upper quartile was 91.7%. The top decile reached 95.9% or more for coding agents, and 94.2% to 94.8% for support, research, data and other agents.